Saoirse, a release engineer, put `ultracode` at the start of a scheduled task prompt and of a script that calls `claude -p`. Neither started a dynamic workflow, Claude Code's script for orchestrating many subagents, and she suspects a bug.

It is working as designed. The keyword triggers a workflow only in a prompt a person types. That covers the interactive prompt, an IDE extension panel, a Remote Control client, and an Agent SDK application that stamps keyboard input's `origin` as `{ kind: "human" }`.

It has no effect when it arrives through a `-p` prompt, an Agent SDK prompt lacking the human stamp, a scheduled task prompt, or a webhook payload or pull request comment relayed into the conversation. A commenter who writes `ultracode` on a pull request therefore won't set off a workflow in her session through the keyword.